# The four thinking types in the Claude Messages API

A request to the Claude Messages API (`messages/create`) controls thinking through an object named `thinking`. Its `type` holds one of four strings: `"adaptive"`, `"disabled"`, `"between_tools"` or `"enabled"`. The type decides which other fields may sit beside it.

**`"adaptive"`** selects adaptive thinking, in which Claude determines whether to think and how much. Two optional fields can join it: `display`, which sets the text that thinking blocks hold, and `block_binding`.

```json
{"thinking": {"type": "adaptive", "display": "summarized"}}
```

**`"disabled"`** asks for no thinking. It stands alone, with no other fields.

**`"between_tools"`** removes up-front thinking, while progress updates still come back with text. Like `"disabled"`, it takes no companion fields. Claude Sonnet 5.5 is the one model that accepts it, and only at `low`, `medium` or `high` effort. Effort is the `output_config.effort` setting for how much work goes into the whole response. Any other model answers `"between_tools"` with a 400 error.

**`"enabled"`** selects extended thinking, a deprecated mode in which Claude thinks against a token budget. The budget goes in `budget_tokens`, which is required. The `display` and `block_binding` fields are accepted here too. When a model supports both `"adaptive"` and `"enabled"`, use `"adaptive"`.

The `block_binding` field belongs to a feature called preserved thinking. It is available only with the `"adaptive"` and `"enabled"` types, and it requires the `thinking-binding-controls-2026-08-01` beta.

| `type` | Required field | Optional fields |
| --- | --- | --- |
| `"adaptive"` | None | `display`, `block_binding` (beta) |
| `"disabled"` | None | None |
| `"between_tools"` | None | None |
| `"enabled"` | `budget_tokens` | `display`, `block_binding` (beta) |